# Quick-reference card: Claude Platform on AWS outside Python and Java

Six more languages have a Claude Platform on AWS client, currently in beta. Each client takes care of AWS Signature Version 4 (SigV4) signing, builds the base URL from the region, and sends the `anthropic-workspace-id` header. (Python's client is `AnthropicAWS`, and Java's is `AwsBackend`.)

| Language | Install | Client | Region option |
| --- | --- | --- | --- |
| TypeScript | `npm install @anthropic-ai/aws-sdk` | `AnthropicAws` | `awsRegion` |
| C# | `dotnet add package Anthropic.Aws` | `AnthropicAwsClient` | `AwsClientOptions.AwsRegion` |
| Go | `go get github.com/anthropics/anthropic-sdk-go/v2/aws` | `anthropicaws.NewClient()` | `AWSRegion` |
| PHP | `composer require anthropic-ai/sdk aws/aws-sdk-php` | `Anthropic\Aws\Client` | `awsRegion` |
| Ruby | `gem install anthropic aws-sdk-core` | `Anthropic::AWSClient` | `aws_region` |
| Rust | `cargo add anthropic --features aws` | `aws::Client` | `.region()` |

Rust needs a second command: `cargo add tokio --features macros,rt-multi-thread`.

**Leaving the region option unset.** These six clients read `AWS_REGION` first and `AWS_DEFAULT_REGION` second. Only TypeScript and Rust among them continue to the AWS config file.

**Credential options**, listed as API key, access key, secret key, named profile:

- TypeScript and PHP: `apiKey`, `awsAccessKey`, `awsSecretAccessKey`, `awsProfile`
- Go: `APIKey`, `AWSAccessKey`, `AWSSecretAccessKey`, `AWSProfile`
- C#: `ApiKey`, `AwsAccessKey`, `AwsSecretAccessKey`, and `AwsProfile`, all on `AwsClientOptions`
- Rust: `Auth::ApiKey` for a key, `Auth::provider()` with `aws_credential_types::Credentials` for the key pair, and `Auth::Profile` for a profile
- Ruby: the secret key is `aws_secret_access_key`, where Python says `aws_secret_key`

An API key travels in an `Authorization: Bearer` header. The key pair and the named profile both lead to SigV4 signing.